**Q: I assumed the cash-flow-snapshot forecast would go in a code block so the columns line up. Isn't that how it's shown in chat?**

It isn't. The cash-flow-snapshot skill in Anthropic's small-business plugin tells Claude to use a markdown table for the forecast in its chat summary and explicitly rules out a fenced code block. The skill gives its reason: the chat surface renders markdown tables, while a fenced block shows up as raw monospace text. So the 30-, 60- and 90-day net rows, with their Expected, Low and High columns, are written as an ordinary markdown table that the chat surface renders for the owner.